**Reject or review: how a rule states its consequence**

Some violations should reject content outright and others should reach a human reviewer. In the Claude Cookbook content moderation pipeline, each rule makes that choice through its `action` key: `block` means reject and `flag` means human review. Leaving the key out gives review, because the Python engine falls back to `flag`:

```python
rr = RuleResult(rule["id"], rule.get("action", "flag"), "clear")
```

Alongside `action`, a rule holds `id`, `policy_ref`, `policy_text`, the `when` condition that describes the violation, and optionally a `scope` condition that limits where the rule applies.